A wedding-planning marketplace spent a year building vendor-matching agents with one shared key. Its rollout plan for company logins says, "Engineers sign in and carry on with the existing agents." A reviewer flags that line.

On a self-hosted Claude Managed Agents server, callers with the `developer` or `user` role can't see a resource that someone else created, and everything created with the server API key before single sign-on was turned on falls into that category. Those agents are absent from lists, and requesting one by ID returns the same answer as requesting an unknown ID, so they will look as though they don't exist. The agents remain visible to `admin` callers and to the server API key.

The plan also can't rely on colleagues passing resources around, since neither role can share a resource with another caller or a group.